**Error codes without classes: Go and Rust**

One Claude API error type can have several causes, and the code in `error.details.error_code` names one of them. Most SDKs give a code its own class. Go and Rust test for equality instead. A Rust program writes a guarded arm on `CallError::Api(error)` and imports `ErrorCode` from `anthropic::error`:

```rust
use anthropic::error::ErrorCode;
use anthropic::CallError;

match err {
    CallError::Api(error) if error.error_code() == Some(&ErrorCode::EnforcedSpendLimitReached) => { /* spend cap */ }
    _ => {}
}
```

A Go program fills `apierr`, a `*anthropic.Error`, with `errors.As()` and then checks `apierr.ErrorCode() == anthropic.ErrorCodeEnforcedSpendLimitReached`. Every code has a matching Go constant.